**Design review: credentials for a shared summarization job on the Claude API**

*Proposal.* Priya's team runs an unattended job that calls Claude each night from a server with no identity provider. The draft plan has the job use Priya's personal Developer API key, created in the Claude Console.

*Comment 1: a key is reasonable here.* Developer API keys are secrets sent with each request, and they suit servers without an identity provider, along with tools that demand a key. Keyless authentication methods exist and deserve a look where they are available. An Admin API key is the wrong kind, because its purpose is to manage an organization.

*Comment 2: the personal key is a poor fit.* It acts as Priya and carries her roles, working in one workspace or wherever her role allows API use. If she leaves the organization or is removed, the key stops working and the job fails. Personal keys are for tools that only their owner runs.

*Comment 3: use a service account key.* This is the recommended type for shared or unattended workloads that must have a key, since one person's departure doesn't affect it. It acts as a service account, works in one workspace or in those where the account's role allows API use, and ends when the service account is archived.

*Action item.* Priya, an organization developer, can't issue it herself, as creating service account keys is reserved for organization admins. Her role lets her create organization-scoped personal keys, plus personal and workspace keys in the default workspace, which has no member list. She will ask an admin for the service account key.